**Claude Community Events**

Claude Community Events are gatherings held around the world for people who build with Claude. Their hosts are Claude Community Ambassadors, who lead the Claude Community in their own cities with support from Anthropic. An attendee gets to meet others who are building with Claude. Anthropic's invitation to the events reads: "Meet others building with Claude, and keep thinking."